**Encodings written by Edit, Write, and NotebookEdit in Claude Code**

Edit, Write, and NotebookEdit, Claude Code tools that change files, write UTF-8, or UTF-16LE behind its byte-order mark. None of them converts a file's encoding on its own. Their UTF-8 check looks at the file's bytes as a whole, so a file intended to be UTF-8 is refused with `File is not valid UTF-8` if it holds even a single invalid byte sequence.